**When the SDK resends the whole conversation after a failed continue**

An application that uses the SDK thread helper for message threads, a beta feature of the Claude API, may see a full-conversation create request go out right after a small continue request failed. That is automatic recovery. A thread lives on the server only for a short time, and when continuing it fails in certain ways, the helper starts over by sending everything one time. The behavior is called a replay, and three error codes on a continue request trigger it: `thread_continue_in_flight`, `thread_already_continued` and `thread_not_found`.